Mail.ReadWrite is one of six Microsoft Graph permissions to revoke in Microsoft Entra to block Claude's Microsoft 365 connector from reading email on work or school accounts. The full list is Mail.Read, Mail.ReadBasic, Mail.Read.Shared, Mail.ReadWrite, MailboxFolder.Read and MailboxItem.Read. Mail.ReadWrite belongs on it because it also allows reading. Revoking it has a side effect: Claude can no longer work with drafts, move messages or label them.